After three years of building up her bakery chain's website, a brand manager wants a new seasonal page. She does not want a mockup produced somewhere else that ignores the look and the material her site already has.

Webflow MCP, which connects Claude directly to the Webflow website platform, works on the real site. According to the Webflow listing on the Claude marketplace, she describes what she wants in plain language, and her agent makes the change in her actual Webflow site. The agent works from three things that are already there: the design system, the content and the data. She might write, "Add an autumn menu page that matches our other pages," and the starting material would be her existing site. What the agent builds opens in Webflow's visual editor, where she reviews it before publishing.